# Decision guide: shaping Claude's output when the OpenAI sampling values are refused

A slogan generator written for OpenAI sets `temperature` to 0.4 in one mode and `top_p` to 0.9 in another. What happens through Anthropic's OpenAI SDK compatibility layer, a tool for testing Claude with OpenAI client code, depends on the model.

**If the model is Claude 4.7 or later (for example Claude Opus 5.6) or Claude Mythos Preview,** drop both fields. Any `temperature` below 1 returns a 400 error, and so does any `top_p` other than `0.99`, its default.

**If the model is an earlier one, such as Claude Sonnet 4.6,** the general rules apply. `temperature` runs from 0 to 1 inclusive, and a value such as 1.3 is capped at 1. `top_p` is passed through to the model.

**If one request carries both fields,** expect a 400 error and remove at least one.

**If the goal is bounding the text,** other controls remain fully available. `max_tokens` or `max_completion_tokens` limits the length, and `stop` works for all non-whitespace stop sequences. `stream` and `stream_options` are supported for incremental delivery.

```python
response = client.chat.completions.create(
    model="claude-opus-5-6",
    max_tokens=2000,
    stop=["###"],
    messages=[{"role": "user", "content": "Write a bakery slogan, then ###"}],
)
```

In this Python call, `client` is an `OpenAI` client whose `base_url` is `https://api.anthropic.com/v1/`, and `model` holds a Claude model name as required.

**If the results disappoint,** look at the prompt's history. One that was refined at length against OpenAI models is probably fitted to them, and Anthropic's Prompting best practices guide is the reference for reworking it for Claude.